**Self-hosted sandboxes on Claude Platform on AWS**

Self-hosted sandboxes are a beta feature on Claude Platform on AWS, with rules specific to that platform. The worker authenticates with IAM/SigV4 or with an AWS-Console API key plus `AnthropicSelfHostedEnvironmentAccess`. Console environment keys don't work there. Sessions on self-hosted environments cannot attach memory stores. The list endpoint `GET /v1/environments/{id}/work` is not supported, while the other work endpoints are.